**Why to normalize renderer options in a Zoom Probe SDK app**

Routing renderer options through one shared utility is what the Zoom plugin for Claude, a partner-built plugin in anthropics/knowledge-work-plugins, advises for apps built on the Zoom Probe SDK. Its validation notes found doc snippet drift, meaning that documentation snippets do not agree with other material on the name of a video options key. A developer reading certain docs will meet `type`. The reference, along with the `zoom/probesdk-web` sample, favors `rendererType`.